**How do I stop the setup component from running in the Helm chart for Claude Platform MCP tunnels, and what work lands on me afterward?**

Set `setup.enabled: false`. That selects External mode, also called the manual flow and labeled "Without programmatic access". No setup component runs, so these tasks are yours:

1. Copy the tunnel token from the Claude Console.
2. Generate a CA and a server certificate, for example with `openssl`.
3. Register the CA in the Console.
4. Supply the token and certificate as secrets to the tunnel stack (the proxy and cloudflared containers).

The value has to be set explicitly, since the chart defaults to Managed mode (`setup.enabled: true`), which provisions credentials through Workload Identity Federation. MCP tunnels on Claude Platform are in research preview.